**MCP Inspector secret storage**

Secret storage in the MCP Inspector (v2), the Model Context Protocol developer tool, uses the operating system's keychain whenever one exists. On a machine without a keychain, the Inspector writes secrets to a file instead. Two points about that file matter: it is plaintext unless you supply a key, and the switch to it happens automatically.